A tester at a property management firm is writing checks for an integration that uses MCP servers through the Claude API beta. He needs sample error details for failures tied to those servers, and he wants the strings to be exact.

The Claude API's Beta reference defines two error details objects with MCP in their names. `BetaMCPServerNameInvalidErrorDetails` carries the first code:

```json
{"error_code": "mcp_server_name_invalid"}
```

`BetaOrganizationMCPServersDisabledErrorDetails` carries the second:

```json
{"error_code": "organization_mcp_servers_disabled"}
```

Each object lists `error_code` as its field, fixed to that one string, so the samples above are enough for his fixtures. One code begins with `mcp_` and the other with `organization_`, which means a check on the prefix `mcp_` would catch only the first. He matches both full strings instead.